**`~/.claude/plugins` copies are editable by developers**

The `~/.claude/plugins` directory is where Claude Code keeps a developer's copy of a plugin, and plugins from a remote marketplace run from that copy. This matters to administrators who force-enable a plugin through the managed `enabledPlugins` setting. When Claude Code runs the plugin from the copy in `~/.claude/plugins`, the developer can edit its hooks, even though managed settings (the settings the organization deploys) are what enabled the plugin.